The `allow` attribute on the Zoom-hosted agent portal iframe lists the browser permissions that the embedded portal receives. According to the Zoom Cobrowse SDK get-started guide in the Zoom plugin for Claude (repository anthropics/knowledge-work-plugins), it must include five entries. These are `autoplay *` for auto-playing media, `camera *` for camera access, `microphone *` for microphone access, `display-capture *` for screen capture and `geolocation *` for location services. The guide's sample agent page writes them like this:

```html
<iframe 
  id="agent-iframe"
  width="1024" 
  height="768"
  src=""
  allow="autoplay *; camera *; microphone *; display-capture *; geolocation *;"
></iframe>
```